**Which part of the 4D Framework deals with using AI responsibly?**

That is Diligence. In the AI Fluency Framework, which Claude Academy's AI Fluency for Students course also calls the 4D Framework, Diligence ensures that AI use has three qualities: it is responsible, it is transparent, and it is accountable. The other three Ds handle different matters. Delegation involves problem awareness, platform awareness and task delegation, Description covers communication with the AI, and Discernment covers critical evaluation. Diligence is a full competency beside them, and all four work together to create genuine AI Fluency.